**Glossary: API tracing terms from the December 2026 Claude Platform releases**

**API tracing.** The Claude Platform feature through which the Claude API exports spans, records of individual pieces of work, for your requests.

**OpenTelemetry destination.** The place that receives those spans. When API tracing became available on Claude Models on Google Cloud (Anthropic managed) on December 15, 2026, the setup called for the `roles/claude.admin` role and a destination added in the Claude Console or with the Admin API.

**Full content.** A destination setting. For requests to the OpenAI-compatible endpoint, a destination set to Full content receives the prompts and the responses in addition to the span.

**`anthropic.chat.completions.create`.** The span for a request to the OpenAI-compatible endpoint, `POST /v1/chat/completions`. API tracing began to cover that endpoint on December 15, 2026.

**MCP client span.** The span for one message that the Claude API sends to your MCP server. Introduced on December 15, 2026, it covered both requests and notifications, such as `initialize`, `tools/list`, and `tools/call`. It appeared on the Messages API and in Claude Managed Agents sessions.

**`traceparent`.** The trace reference that your MCP server receives from the Claude API. It refers to the MCP client span of the request or notification that the server is handling.

**`anthropic.model_request`.** A span for a call to a model. From December 16, 2026, each call that the advisor tool made to its model had one, and it held the advisor's model and token usage. The release of that day also brought compactions in Managed Agents sessions under API tracing.